**Q: We registered our own Entra app for the Claude Office add-in. I assume the app ID in the Bedrock script can stay at its default, since it's still Claude's add-in. Correct?**

No, it has to change. The Bedrock script in the claude-for-msft-365-install setup wizard starts with Anthropic's app ID:

```bash
CLAUDE_APP_ID="c2995f31-11e7-4882-b7a7-ef9def0a0266"
```

That value goes into the OIDC provider's client ID list and into the `aud` condition of the IAM role's trust policy. When a manifest carries your own Entra app through `graph_client_id`, the add-in signs in as that app, so the ID token's `aud` is your app's client ID. AWS rejects the token unless that ID is listed. Set `CLAUDE_APP_ID` to your app's ID instead of Anthropic's.